**Comparing the Slack and Linear webhook bridges in claude-quickstarts**

Anthropic's claude-quickstarts repository contains two projects that connect a team tool to a Claude Managed Agent with the same pattern, a stateless webhook bridge. In both, the details needed to deliver the answer are written into the Managed Agents session's metadata when the session is created, and the `session.status_idled` webhook reads them back to post the reply.

| | Managed Agents: Slack | Managed Agents: Linear |
|---|---|---|
| What it is | A Slack bot | An agent on Linear's Agent Platform |
| How a person reaches it | An `@mention` | An @mention or an assignment |
| What creates the session | The `@mention` | An `AgentSessionEvent` |
| Stored in session metadata | Channel and thread | Linear session ID and organization ID |
| Where the reply appears | In the thread | As a comment |

The Slack bot runs with no database and no long-lived connection. The Linear agent is installed through Linear OAuth with `actor=app`.

A third quickstart also posts to Slack but works differently. Managed Agents: Daily Brief is a scheduled agent, so a schedule starts it rather than a mention. Each weekday it reads your Slack channels and GitHub pull requests and posts one short brief to Slack. Its deployment is defined entirely as files applied with `ant apply`, covering the agent, the environment, two memory stores, a vault and a cron deployment. The Slack quickstart therefore answers a person who asked something in a thread, while Daily Brief produces a weekday summary on its own timetable.